The page titled "IAM actions for Claude Platform on AWS" is only part of the checklist for a custom policy that sets up Enterprise Frontier Safeguards (EFS, beta). It lists `AssumeConsole`, `CreateWorkspace`, `ListWorkspaces`, `GetWorkspace`, `UpdateWorkspace`, `RegisterKey`, `ListKeys` and `GetKey`, which you need to add cloud resources and turn on EFS. It might omit ten further `aws-external-anthropic` actions for storage, programs, workspace policy and compliance, including `RegisterAccountExternalStorage` and `UpdateComplianceSettings`. Your policy must allow those ten regardless.